An `anthropic_federation_rule` ties an issuer to a service account, with a scope and a workspace, in the Anthropic Terraform provider. A matching GitHub Actions run trades its OIDC token for a short-lived Claude API access token that acts as the account in that workspace. The workflow authenticates with the rule, so its `id` is output:

```hcl
resource "anthropic_federation_rule" "deploy" {
  name      = "research-deploy"
  issuer_id = anthropic_federation_issuer.github.id
  match = {
    claims = {
      repository_id       = var.github_repository_id
      repository_owner_id = var.github_repository_owner_id
      ref                 = "refs/heads/main"
      event_name          = "push"
    }
  }
  oauth_scope = "workspace:developer"
  target = {
    service_account = { service_account_id = anthropic_service_account.ci.id }
  }
  workspace_id = anthropic_workspace.research.id
}

output "federation_rule_id" {
  value = anthropic_federation_rule.deploy.id
}
```